**Q: We run Claude Code through an LLM gateway that doesn't offer the default Haiku model. What happens when I ask Claude how a Claude Code feature works?**

Questions about Claude Code features go to claude-code-guide, a built-in helper agent that normally runs on Haiku. It can switch models when two conditions both hold: the default Haiku isn't available in your cloud provider account or LLM gateway, and you haven't pinned a Haiku model.

In that case, the agent can use the value of the `CLAUDE_CODE_SUBAGENT_MODEL` environment variable, or else your conversation's model. With your gateway and no pinned Haiku, that fallback applies. If you have pinned one, the second condition isn't met.